**The answer to a wait call**

The answer to a wait call is an ordinary `tool_result` block in the next `user` message. A wait call is how Claude waits for async tool output in the Claude API, on models that support async tools. Late results, which carry output for an earlier call, go in the same message. The answer can't be a running result (`"status": "running"`). Below, `toolu_02` is the wait call and `toolu_01` is the earlier slow call:

```json
{
  "role": "user",
  "content": [
    { "type": "tool_result", "tool_use_id": "toolu_02", "content": "A result arrived." },
    {
      "type": "tool_result",
      "tool_use_id": "toolu_01",
      "content": "227 passed, 1 failed: test_login"
    }
  ]
}
```